**npm or CDN: two ways to load the Zoom Apps SDK**

The Zoom Apps SDK provides JavaScript APIs to web apps running inside the Zoom client. The `zoom-apps-sdk` skill, in the Zoom plugin of Anthropic's knowledge-work-plugins repository, shows two ways to bring it into a page.

| | npm | CDN |
|---|---|---|
| Intended for | Frameworks (the skill's recommendation for them) | Vanilla JavaScript |
| How to load | `npm install @zoom/appssdk`, then `import zoomSdk from '@zoom/appssdk'` | Script tag for `https://appssdk.zoom.us/sdk.js` |
| Variable | Module-scoped `zoomSdk` | Global `window.zoomSdk` |
| Naming hazard | None | `let zoomSdk` fails |

The naming hazard is the most important difference. Because the CDN script already defines `window.zoomSdk`, declaring `let zoomSdk` produces "SyntaxError: redeclaration of non-configurable global property". Any other name avoids it, and the skill uses `let sdk = window.zoomSdk`.

Initialization has the same shape either way. The app awaits `config()` with a `capabilities` array and a `version`, and both quick-start examples pass `version: '0.16'`. The npm example requests 'shareApp', 'getMeetingContext', 'getUserContext' and 'openUrl', while the CDN example requests the first three:

```javascript
let sdk = window.zoomSdk;

const configResponse = await sdk.config({
  capabilities: ['shareApp', 'getMeetingContext', 'getUserContext'],
  version: '0.16'
});
```

Both examples also put the `config()` call inside try/catch and fall back to a demo or preview mode when the app is not running inside Zoom. The CDN version adds two details: it starts `init()` on `DOMContentLoaded`, and it sets a 3-second timeout that shows demo mode if the SDK object is missing.